**Q: Our best reps have lines that just land, and good answers to pushback. Is there anywhere in the Brand Voice plugin's guidelines where that gets captured?**

Look at "Language That Works" in the guideline template of Tribe AI's Brand Voice plugin for Claude Cowork. Entries there are ranked by effectiveness, drawing on conversation analysis if it is available, and fall into three groups. Top Phrases lists each phrase with the context for using it and an analysis of why it works. Questions That Engage lists each question with the typical outcome it leads to. Objection Handling Patterns records a common objection, the response pattern showing how top performers answer it, and why that response works. The template's usage notes say to omit "Language That Works" when transcript data is unavailable.